`anthropic.claude-sonnet-5-5` is the ID for Claude Sonnet 5.5 on Amazon Bedrock. The separate Amazon Bedrock (bedrock-runtime) offering puts `global.` in front of it. Every other platform uses no prefix.

| Model ID | Where it is used |
| :---- | :---- |
| `anthropic.claude-sonnet-5-5` | Amazon Bedrock |
| `global.anthropic.claude-sonnet-5-5` | Amazon Bedrock (bedrock-runtime) |
| `claude-sonnet-5-5` | Claude API, Claude Platform on AWS, Microsoft Foundry, Claude Models on Google Cloud (Google managed and Anthropic managed) |